The Claude API's Add Federation Rule Workspace endpoint (beta) takes two identifiers, both strings. The path parameter `federation_rule_id` is the ID of the workload identity federation rule and fills the placeholder in `POST /v1/organizations/federation_rules/{federation_rule_id}/workspaces`. The body parameter `workspace_id` is the tagged ID of the workspace to enable the rule for, sent as JSON:

```json
{
  "workspace_id": "wrkspc_01AbCdEfGhJkLmNpQrStUvWx"
}
```